# On-call runbook: refusals and fallback in a Claude API service

**Know what a refusal looks like.** Some Claude models have safety classifiers that can decline a request. Such a classifier refusal comes back as a normal response. Error-rate alerts and exception logs therefore do not reveal it.

**Identify which fallback the service uses.** Fallback means retrying the refused request on another model, and Claude Platform offers it in two places.

- *Server-side fallback.* The API performs the retry on a fallback model inside the same call, and the application receives one response.
- *Client-side fallback.* A middleware in the Anthropic SDKs resends the refused request to the fallback models that the team has listed.

**Look at the matching traces.** Claude Platform supports OpenTelemetry tracing for Messages API requests, tool uses and Managed Agents sessions, with spans from two origins.

- *SDK tracing* shows the application's view. The Anthropic SDK emits a span inside your application for each request it sends and for each tool that its tool runner runs.
- *API tracing* shows the server's view. The Claude API delivers spans to your observability platform for each model request and tool use that it runs.

Begin with SDK spans to learn what the application sent, then use API spans to learn what the Claude API ran.

**If someone asks about the cost of a retry.** Moving a cached conversation to a second model raises the question of paying for the prompt-cache write again. Fallback credit addresses it: a refused request retried on another model is billed as though the conversation had used that model from the beginning, so the cache write is not charged twice.